**The `limit` parameter of List Service Account Workspace Members**

`limit` is an optional numeric query parameter on the Claude API's List Service Account Workspace Members endpoint, `GET /v1/organizations/workspaces/{workspace_id}/service_accounts`. It sets the number of results per page. The default is 20, the minimum is 1 and the maximum is 100.

```bash
curl "https://api.anthropic.com/v1/organizations/workspaces/$WORKSPACE_ID/service_accounts?limit=50" \
    -H "Authorization: Bearer $ANTHROPIC_API_KEY"
```

In this call, `$ANTHROPIC_API_KEY` must contain an `org:admin` OAuth access token; an Admin API key is not accepted.